**Q: Reviewing a pull request for Claude Managed Agents, and the `multiagent` block has three nested keys. What does each one do?**

With type `multiagent_20261001` (beta), each member has its own job. `subagents` holds the roster, meaning the agents that the coordinator can delegate to. `workflows` controls dynamic workflow runs, which suit work with many pieces. `advisor` holds an advisor that the agent consults mid-turn. Flag any advisor placed in the roster, because it is never a roster entry. In Python:

```python
multiagent={
    "type": "multiagent_20261001",
    "subagents": {"type": "enabled", "predefined_agents": [reviewer.id]},
    "workflows": {"type": "enabled"},
    "advisor": {"type": "enabled", "model": ...},
}
```

Amazon Bedrock is the exception: there `multiagent` takes only the older `coordinator` type, and advisor models are not available.